Two problems can appear after a first summary on the Claude API. A later turn may need information that the default summary omitted, and the fix is to supply your own summarization prompt, which takes the place of the default one. The conversation may also become long a second time, and the fix is to compact again, even though a compaction block already opens it. Both options belong to compaction on demand, which is in beta.